Downloading a skill version is an Agent Skills operation that Microsoft Foundry lacks. A developer on a Hosted on Anthropic deployment can use Skills (bundled instructions, scripts and templates for Claude) in Messages API requests with all models, yet code that retrieves a version through the download endpoint has no support on that platform. The unsupported call is:

```
GET /v1/skills/{skill_id}/versions/{version}/content
```